**Can I wrap `BetaAutoResumeMiddleware` inside my own logging middleware in Ruby? And does it cover every kind of request?**

Don't wrap it. In the Anthropic Ruby SDK, this beta middleware for resuming turns that stop early has to go directly into `middleware`:

```ruby
client = Anthropic::Client.new(middleware: [Anthropic::BetaAutoResumeMiddleware.new(max_resumes: 3)])
```

Added like this, message threads (server-side conversations, also beta) resume their turns within the same limits. Wrapped in another middleware, threads do not resume and tool runners ignore its limits.

It also leaves some requests alone: those that set `thread` themselves, `count_tokens`, and batches. If one of those needs the `resumption-2026-10-08` beta, pass it in `betas` yourself.